A podcast-hosting assistant on Claude Fable 5.2 uploads episodes through a tool whose description ends with the current access token. The token refreshes every hour, and each refresh costs long sessions their earlier reasoning.

The cause is preserved thinking on the Claude API. Each `thinking` block has a `signature` recording the system prompt, the set of `tools` and the messages that came before it, and the API requires a match when the block is replayed. A description with a new token in it is a re-rendered tool, so later thinking is dropped or the request fails.

The developer takes the token out of the description and freezes every tool's description and schema text for the life of the conversation. The same audit should look for dates, live listings and version strings inside descriptions, because each of them changes the tool text in the same way.